A general counsel at a private company opens the seller's shared deal folder and sees far more files than anyone on his small team could read closely. He wants to know which few of them could affect the acquisition. In Anthropic's claude-for-legal repository, the corporate-legal plugin's diligence-issue-extraction skill is meant for this moment. It is intended for use when a user says things like "review the data room", "extract issues from [folder]", "diligence review" or "what's in the VDR", or simply points at documents in the VDR, the virtual data room. The skill describes its purpose with an illustration: "The VDR has 2,000 documents. Somewhere in there are the 30 that matter for the deal." It reads documents against the team's diligence categories and materiality thresholds to find and write up those issues.